A buyer at a foundry customer's plant assumes that because the company's order system lists every vendor, the setup interview for Claude for Manufacturing won't need anything more about suppliers. The plugin's `onboarding` skill draws a distinction here: the ERP holds vendors, not approvals. Where NetSuite or Infor M3 is connected and live, Claude is told to read the vendor list from it and then ask only which of those vendors are approved for which commodity.

For the plant's standard clause list and approved supplier list, the skill has Claude request the existing documents instead of rebuilding them question by question in conversation. Its reasoning is that these lists already exist and somebody in purchasing has them, so the buyer only needs to find and send the files.